# A Pairing Session on Progress Messages for Workflow Runs

Two engineers are adding chat notifications for dynamic workflow runs in Claude Managed Agents (beta), the multi-thread jobs that a session's agent starts.

**Priya:** The first message should announce the run. What do we have to work with?

**Tomas:** `workflow_run.created` gives a `workflow_run_id` beginning with `wrun_`, plus a `name`. The model may have written the name, or the server may have assigned it.

**Priya:** I'd put the `description` on a second line.

**Tomas:** Only when there is one. It's `null` if the workflow gives none.

**Priya:** Next is a line such as "Now in phase: Review". I see no name on `workflow_run.phase_started`.

**Tomas:** It has none. The created event includes `phases`, the phases the workflow declares, each with an `id`, a `name` and a `description`. We save that list per run and look up `workflow_run_phase_id` in it:

```python
def phase_label(phases, phase_id):
    for phase in phases:
        if phase["id"] == phase_id:
            return phase["name"]
    return phase_id
```

**Priya:** Is the last line ever reached?

**Tomas:** Not today, since the id always matches an entry. The API doesn't promise that will stay true, so printing the id is the fallback.

**Priya:** When the phase finishes I want to edit the message that announced it.

**Tomas:** `workflow_run.phase_ended` has the same two keys as the start event, `workflow_run_id` and `workflow_run_phase_id`, and adds `phase_started_id`. That extra key links the end to its start. Pair on it and not on arrival order, because the handler should accept more than one open phase even though phases currently run one at a time.